`toolRunner` in the Anthropic TypeScript SDK runs the loop for a custom driver of Claude's browser use tool (beta toolset). The driver instance goes in `tools`, `runToolsEagerly: true` lets a call start before the response ends, and `finally` closes the browser. `MyBrowser`, `backend`, and `urlPolicy` are your driver, automation wrapper, and URL check.

```typescript
const browser = new MyBrowser(backend, { urlPolicy });
try {
  const runner = client.beta.messages.toolRunner({
    model: "claude-opus-5-6",
    max_tokens: 1024,
    tools: [browser],
    messages: [{ role: "user", content: "Open example.com" }],
    stream: true,
    runToolsEagerly: true
  });
  for await (const stream of runner) {
    console.log(await stream.finalMessage());
  }
} finally {
  await browser.close();
}
```